Consistent use in reps' daily work is the test a Claude skill must pass before Anthropic's business development team promotes it. Once the team has established that pattern of use, the skill moves into a shared plugin that holds the most-used skills. Rep John Albert described this arrangement in August 2026 to illustrate one of his tips for business development teams new to Claude: "Share skills across the team."